On Monday morning, an IT administrator finds that the dashboard showing his organization's Claude API traces has been empty since Saturday. Nobody on his team touched the export settings over the weekend.

One possibility to check is that the Claude API itself turned the export off: the API can disable a telemetry destination, which is the OTLP/HTTP endpoint that receives OpenTelemetry spans. Spans go only to enabled destinations that cover a workspace, so the destination's current state matters. The beta endpoint Retrieve a Telemetry Destination reports it.

```bash
curl https://api.anthropic.com/v1/organizations/telemetry_destinations/$DESTINATION_ID \
    -H 'anthropic-version: 2026-10-21' \
    -H "Authorization: Bearer $ANTHROPIC_API_KEY"
```

He reads the `state` field, where an enabled destination shows `{"type": "enabled"}`. The same response includes `delivery_health`, with the latest delivery results. Anthropic's OpenTelemetry export guide explains when the API disables a destination.